A game studio's administrator planned to push new settings on Monday and update the app across Linux, Windows and Mac machines later that week. For the keys added in Claude Desktop v5.11492.0 (2026-11-12), that order was backwards.

Those keys were `remoteFileDownloads` (beta), `autoModeClassifierModel`, `builtinBrowserClientCertificateHosts`, `enforceConsoleSignInOrgList` and `deploymentLogo`. All devices had to be updated before the keys went into a device profile. Older versions on Linux could refuse a profile with any key they did not know, and older versions on Windows refused a profile with only such keys. The settings made in Setup then stopped applying as well.

There was one exception. `builtinBrowserClientCertificateHosts` lists the sites allowed a client certificate in the built-in browser and preview panes. To keep sites working through the update, it was to be added first on macOS, and in a Windows policy that set other keys.